An empty object, `{}`, is what a deleted claude.ai project shows in place of tags, and an organization that isn't eligible for tags sees the same. A `null` never appears there. Tags that the Compliance API fails to read are signaled differently, by a 503 error on the request. All of this describes the `tags` object in Get project details, the Claude Enterprise endpoint that supplies project tags, which List projects leaves out.